Nobody on Dana's small team remembers to ask for a review, so she wants Claude to start by itself on pull requests, with no one typing a comment first. Claude Code Action v1.0 handles this through automatic mode detection. When the workflow supplies a `prompt` input, the action runs in automation mode, which executes immediately without waiting for @claude mentions. The migration guide describes this mode as suited to scheduled tasks and PR automation. Dana does not set `mode: "agent"` as v0.x workflows did, because the `mode` input is deprecated and the presence of `prompt` decides the mode.

```yaml
- uses: anthropics/claude-code-action@v1
  with:
    prompt: |
      REPO: ${{ github.repository }}
      PR NUMBER: ${{ github.event.pull_request.number }}

      Review this PR for security issues
    anthropic_api_key: ${{ secrets.ANTHROPIC_API_KEY }}
```